**I like Claude Code's dark look and only want to tweak the accent plus the error and success colors. Could someone show me a complete file?**

Save this as `~/.claude/themes/dracula.json`:

```json
{
  "name": "Dracula",
  "base": "dark",
  "overrides": {
    "claude": "#bd93f9",
    "error": "#ff5555",
    "success": "#50fa7b"
  }
}
```

The `base` value keeps the built-in dark preset as the foundation. Inside `overrides`, the `claude` token recolors the prompt accent, `error` recolors error text, and `success` recolors success text. All other tokens fall through to the dark preset. The theme appears in Claude Code's `/theme` list under the label Dracula, taken from `name`. If it's your first theme file and it doesn't show up there, restart Claude Code once.